**Keyboard and screen reader access in the Claude Code VS Code extension**

People who work in VS Code with a keyboard or a screen reader gained two controls on September 10, 2026, in Claude Code 2.1.268. To choose a different save location for an always-allow permission rule, they could press the Left or Right arrow key. To jump to the most recent message in the conversation, they could run the command named "Claude Code: Focus last message".